No Owner has to be reachable for a turned-off Security posture page in claude.ai to be restored. A Primary owner can do it, as can anyone with a custom role that includes **Owner access**, even though the on-page notice mentions only an organization owner. The people who see that notice cannot restore the page themselves and are shown no **Turn on** button. They are the members whose sole access comes from **Can view** or **Can manage** in the **Security posture** row of a custom role.